**Q: Walk me through what happened at Insight Health when a production alert fired. Where did the agents stop and the humans start?**

Anthropic's September 2026 article described two agents working each alert: Claude Tag, which brings Claude into Slack, and Zeus, built by Insight Health on the Claude Agent SDK. They queried production data, checked it against the code and recent deploys, and compared it to past tickets, reporting progress in the Slack thread. After identifying the root cause, they opened a draft pull request and monitored the tests. An engineer then reviewed and merged. Claude Tag's channel memory helped: it recognized a new complaint as a known issue with a fix pending, recalled investigations from weeks earlier, and followed standing instructions unprompted.